**Centralized Management and identity provider settings**

Centralized Management changes where identity settings for Claude and Claude Console organizations are handled. When a parent organization is enrolled in it, the parent's Owners and Admins manage identity providers, single sign-on (SSO) certificates, and verified domains at admin.claude.com. That site takes the place of the individual Claude or Console organization's settings for these three items, which matters to anyone planning to switch an organization to a different identity provider.